**When fixing corner cases isn't enough**

Users of a Claude application often behave in ways the developer never thought about, even after the prompt was adjusted for one or two tricky cases. Those adjustments improve on a single trial run, but they address only the situations the developer happened to notice. This partial improvement is what comes from the approach of testing a prompt a few times and tweaking it.